The founder of a recipe-sharing startup has watched her monthly AI bill climb along with her user count. Her service tags and condenses recipes using Claude Haiku 4.5, and she asks whether a newer model could bring the bill down.

Anthropic says that Claude Haiku 5.5 (`claude-haiku-5-5`) costs on average around 75% less to run than Claude Haiku 4.5. The figure is Anthropic's, and it is an average, so her own savings may differ from it.

She can estimate her case from the listed prices. For prompts under 100K tokens, Claude Haiku 5.5 costs $0.10 per million input tokens and $0.50 per million output tokens. Anthropic also tells developers moving from Claude Haiku 4.5 to expect the same text to use more tokens, so she measures token counts on the new model before projecting the bill.